**Sorting files into the right folders**

Nadia, a training coordinator at a fire department, has a pile of command definitions, a lookup spreadsheet and a readme. She has put them in folders named `Commands` and `Skills` and wants the package to upload cleanly.

A plugin package for Claude for Government uses fixed folders, all lowercase and case-sensitive, so she renames hers:

- `commands/` and `agents/` take `.md` files.
- `hooks/` and `monitors/` take `.json` files.
- `skills/` takes `.md`, `.txt`, `.json`, `.yaml`, `.yml` and `.csv`.
- `.claude-plugin/` holds the manifest, `plugin.json`, and an optional `icon.png`.

The root can also hold files such as `README.md`, `LICENSE` and `CONNECTORS.md`. Other text files in those formats are accepted at the root or in folders of her own, and any other file type is rejected. Nadia saves the spreadsheet as `.csv`.